**`gen_ai.response.finish_reasons` and `anthropic.request.id` on chat completions spans**

`gen_ai.response.finish_reasons` is a `string[]` attribute on the Claude API's `anthropic.chat.completions.create` OpenTelemetry span, which covers requests to the OpenAI-compatible endpoint. It holds the response's `finish_reason`, for example `["stop"]`. The span carries it instead of `anthropic.message.stop_reason` and `anthropic.message.stop_details.category`, two attributes found on `anthropic.messages.create`. On the same span, `anthropic.request.id` is a string that contains the value of the `x-request-id` response header.